**Q: Full list of 400 error codes for the Claude Tag update-bundle-plugins call?**

The Claude API's beta Update Bundle Plugins endpoint for Claude Tag (`POST /v1/organizations/claude_tag/bundles/{bundle_id}/plugins`) has six error codes with HTTP status 400, each given as the value of `error.details.error_code`:

- `bundle_attachment_not_supported`
- `bundle_on_call`
- `cmek_not_ruled_out`
- `cmek_operation_unsupported`
- `plugin_limit_exceeded`
- `plugin_not_available`

Two of them concern what you put in `plugin_ids`. `plugin_limit_exceeded` means that the update adds an entry and the list would hold more than 200 distinct entries. `plugin_not_available` means that the update adds a Plugin that is not available to the organization. The endpoint has separate codes for 403 and 409, and it can return the Claude API's general HTTP errors as well.